# How to fix sign-in problems for an Enterprise Admin Console connector in Claude for M365

These steps are for admins whose Claude for M365 Office add-ins run on a third-party platform and use an MCP (Model Context Protocol) server from the Enterprise Admin Console as a connector. Pick the procedure that matches what users report.

## Users see "refused the credentials it was sent (HTTP 401)"

The add-in attempted the connection without a user sign-in, and the server returned `401`.

1. Check that every entry under "Headers" is still valid on the server.
2. If the server needs a credential, set "OAuth" to "Auto-register (dynamic client registration)" so that members sign in.
3. Confirm that the server meets the add-in's OAuth sign-in requirements, which it must do once that setting is chosen.

## Users see "Connect" on a server that needs no authentication

The add-in is presenting a sign-in that the server can't finish.

1. Add at least one entry under "Headers", for example `X-Tenant-ID`.
2. Set "OAuth" to "None".
3. Make sure the server allows that header, in line with the CORS (Cross-Origin Resource Sharing) requirements for connectors.
4. Retest after the add-in reloads. A copy that was already running can keep displaying "Connect" until then.

## Users select "Connect" and get an error

1. Ask the user to read the error on the card that "Connect" opens. It doesn't appear in the connector list.
2. Compare the MCP server with the OAuth sign-in requirements.
3. Compare its authorization server with the CORS requirements for connectors.